**Isn't one tool per endpoint the cleanest design? I was taught that small, single-purpose functions are best.**

For custom tools in Claude Managed Agents (beta), the recommendation goes the other way: consolidate related operations into fewer tools. Instead of defining `create_pr`, `review_pr` and `merge_pr` separately, define one tool with an `action` parameter that selects the operation.

The benefit is in tool selection. Claude decides which tool to call, and fewer, more capable tools reduce ambiguity in that choice and make the tool surface easier to navigate. Group only operations that are related, as those three pull request actions are. In the combined tool's description, explain what `action` means and how it changes the tool's behavior.